**Two migrations compared: Bun's Rust port and Mike Krieger's TypeScript port**

Anthropic's July 16, 2026 article on large-scale code migrations with Claude Code draws on two projects. Jarred Sumner moved Bun from Zig to Rust, and Mike Krieger moved a Python codebase to TypeScript. The article's six-step process mostly follows Sumner's methodology, which places reviews and gates at every stage. Krieger used a similar structure and similar loop workflows, but several of his choices differed.

| Decision | Sumner (Zig to Rust) | Krieger (Python to TypeScript) |
|---|---|---|
| Overall flow | Reviews and gates at each stage | Full end-to-end runs, with rules and workflow revised between them |
| Architecture | Same structure as the original | Complete redesign |
| Rulebook form | Primarily lookup tables for types and idioms | A design document |
| Gap inventory | Built up front | Built by auditing after translation |
| Compiler | Banned from the translation loop | Run inside every loop |

The rulebook is the set of instructions that translation agents follow. In its lookup-table form it points to the gap inventory, a file capturing the implicit knowledge behind harder-to-translate components. The article adds that a team may need to inventory gaps both before and after translating.

Krieger threw away the output of each end-to-end run until the third one. For his main migration he fanned out 12 subagents on Claude Sonnet (no version number is given). This fits the implement, review and fix loop used from step 3 onward, in which implementer work can go to smaller models while reviewers stay on larger ones.

Compile speed explains the last row of the table. The TypeScript compiler checks a unit in seconds, so Krieger could call it in each loop. Cargo takes minutes, so Sumner deferred compilation to step 4.